A git-hosted Claude Code plugin marketplace is a `.claude-plugin/marketplace.json` file, kept in a git repository, that lists plugins for people to install. Its audience is set by access to that repository. Anyone who can clone the repository can install from the marketplace. If the repository is private, the marketplace is private as well.